A pulmonologist advising an immunotherapy trial team asks how a protocol row might describe handling moderate lung inflammation. The clinical-trial-protocol skill in Anthropic's anthropics/healthcare repository uses exactly this case as its example format for the intervention-specific toxicity table in protocol Section 6.2. For Grade 2 pneumonitis, the action is to hold the intervention. Management is prednisone 1 mg/kg/day, tapered over 4-6 weeks. The intervention resumes at a reduced dose level only when two conditions are both met: the pneumonitis has resolved to Grade ≤1, and the steroid taper is complete. Grade 3-4 pneumonitis, or a recurrence at Grade 2, leads to discontinuation. The row shows Claude the format to follow, with columns for toxicity, grade, action, management, intervention restart and discontinuation. It is part of a preliminary protocol and is not medical advice.